**Precedence order for Claude Tag edits: Slack, claude.ai, API. Which one outranks the others?**

None of them. Claude Tag, Claude's teammate role in Slack, doesn't rank the places a change comes from. When the same setting is changed more than once, the later change wins.

Say an admin edits a workspace's instructions in claude.ai on Monday and your job rewrites them on Tuesday through the Claude Tag API (beta, Claude Enterprise only). The job's version applies. Swap the days and the admin's version applies instead. An edit made in Slack follows the same rule.

Keep this separate from inheritance, which describes how values pass from the organization's Slack defaults to a workspace and then to a channel. To stop most manual changes, use Claude Tag read-only mode.